Keeping a Claude Code plugin and its dependency in one parent folder saves you from naming each directory separately when you test them locally. Instead of `claude --plugin-dir ./my-dependency --plugin-dir ./my-plugin`, give the parent folder once. A folder that isn't itself a plugin is loaded as a folder of plugins. On Claude Code v2.1.265 or later, you do this by passing the shared folder to a single `--plugin-dir` flag.